Marisol manages IT for a shipyard whose engineering network has no route to the public internet apart from a few approved hosts. Her designers want Claude Desktop on third-party (3P), the deployment that runs sessions against the organization's inference provider, but `downloads.claude.ai` isn't on the allowed list. The offline installer for Claude Desktop on 3P exists for this case: it installs the app on networks that can't reach `downloads.claude.ai`.

The yard also has Windows and Linux machines that were set up earlier with the standard package. On those two platforms, she can replace the standard package with the offline package. For Windows devices that already have the standard package, there is a dedicated replacement procedure that begins by listing the installed and provisioned packages.